**Detach Bundle in the Claude Tag organization API**

Claude Tag has a set of organization endpoints in the Claude API, and one of them is Detach Bundle. This endpoint is in beta. Its job is to detach a Bundle from a Slack channel or from a Slack workspace, and the same route serves both cases:

```
DELETE /v1/organizations/claude_tag/bundles/{bundle_id}/targets/{target_id}
```

Two string identifiers in the path select what gets detached, and each can be recognized by its prefix. The first, `bundle_id`, names the Bundle and begins with `capp_`. The second, `target_id`, names the Bundle Target and begins with `btgt_`.

The word "target" can mislead a newcomer. Since the Bundle is being detached from a channel or a workspace, it is tempting to put Slack's identifier for that channel or workspace in the last path segment. That value never belongs there. A Bundle Target has an identifier of its own, and `target_id` always carries that `btgt_` value.

When the detach succeeds, the Claude API answers with HTTP 200 and a `BetaClaudeTagDeletedBundleTarget` object, whose purpose is to confirm that the Bundle was detached. With placeholder values, the body looks like this:

```json
{
  "id": "id",
  "bundle_target_id": "bundle_target_id",
  "type": "bundle_target_deleted"
}
```